Sorting and filtering are the only jobs JavaScript may do in a Claude for Legal dashboard shown in Cowork or Claude Desktop. A small inline sorter works on an HTML `<table>` that carries `data-sort` attributes, while inline SVG or Unicode block characters draw the charts. Everything, CSS included, lives in one self-contained HTML artifact that pulls nothing from a CDN, npm or any other external dependency. Anthropic's dashboard template in the claude-for-legal repository sets these rendering rules.